**No proxy, no gateway, and Claude Code's auto mode keeps telling me the session isn't eligible. What else could it be?**

The likely explanation is rollout. That notice appears when auto mode's server-side checks, which vet actions such as shell commands before they run, aren't reaching your session. Whether a platform or region performs those checks depends on that platform's rollout, so they may not have arrived yet for your platform, your region, or your credential. A notice that keeps returning with nothing between Claude Code and the API points to this cause. To confirm it, contact support or your company's admin, or report it from Claude Code with `/feedback`.